A graduate student named Lin pasted a single paragraph into Claude asking it to review her survey data notes, pick a statistical approach, draft a methods section and suggest figures, all at once. The answer skimmed each part and did none of them thoroughly.

Complex requests to Claude should be broken into substeps. Lin can lay the work out as an ordered list in her prompt:

```
1. Read my notes and list the variables I collected.
2. Recommend an analysis approach and explain why.
3. Draft a methods section using that approach.
4. Suggest which results to show as figures.
```

Written this way, one large ask becomes four clear, specific instructions. Anthropic lists breaking a complex request into substeps among its principles for prompting Claude, alongside explaining the ask simply and giving plenty of context.